**Q: For Safety Cases under Enterprise Frontier Safeguards, does the response clock begin when one of our reviewers opens the case?**

It begins earlier. You have 7 days to respond, counted from the moment Anthropic sends the Safety Case. A case that sits unnoticed is already using up that window. On Claude Models on Google Cloud (Anthropic managed), a workspace with Enterprise Frontier Safeguards (EFS, in beta) has your bucket selected under **Safety Case and Transcript storage**, so monitor that bucket to learn when a case arrives. Anthropic Human Review is always off with EFS, which leaves the review of Safety Cases to your team once the change has taken effect for the workspace.